Integration tests for a concert-tour routing app assert a fixed order: a job is announced, and the very next status must be "running" within seconds. They fail intermittently.

The assertion is stricter than what Claude Managed Agents (beta, header `managed-agents-2026-04-01`) promises. For an agent with dynamic workflows turned on, creating a workflow run and starting it are reported separately on the session's stream. `workflow_run.created` announces the run. `workflow_run.status_running` is sent when the run starts, which can be a while later. A run that is idle from the start might get `workflow_run.status_idle` first.

Better tests accept either status after creation and allow for a delay. They also need an exception for interrupts: a status event follows `workflow_run.created`, but after an interrupt it might not.